**What exactly is Omni Analytics in the Claude Marketplace?**

Omni Analytics appears among the agents and products in the Claude Marketplace, where it is labeled an AI analytics platform powered by Claude. Omni describes its platform as built on a governed semantic layer. In Omni's account, that layer holds a semantic model with the metrics and joins an organization has defined, along with the context and permissions its data team manages. The listing's headline claim reads: "Everyone can ask data questions through Omni's governed semantic model and context." The questions people ask about their data therefore go through definitions that the organization governs.